Users of an AI application rarely all ask for the same kind of thing, and the handling that suits one type of request may not suit another. A developer working with the Claude API can deal with this by categorizing requests as they arrive and directing each one to a specialized pipeline, so that no single prompt has to cover everything. This categorize-then-direct pattern is called a routing workflow.